Replaying an old Claude Managed Agents session can turn up tool-use events that state an outcome but name no permission policy, because they predate the `evaluation` field. The policy can still be inferred. A call marked `"ask"` is read as governed by `always_ask`, and a call marked `"allow"` is read as governed by `always_allow`. The value that drives this inference is the event's top-level `evaluated_permission` string.